# Worked example: upgrading classic Claude projects

Priya's Claude Team organization has turned on the new version of projects, which is in public beta on Team and Enterprise plans. Her classic projects, those on the earlier version, haven't moved, and they appear in one list with new projects. Upgrading is optional and happens one project at a time, and most projects can be upgraded by the user who created them.

**Launch plan, which she created.** She can't start the upgrade in Claude Mobile, so she leaves her phone aside. After she upgrades, the original is archived and can be restored, though work done in the new project doesn't move back. Tasks that ran in Claude Desktop stay on that computer. In the new version, threads (one for each piece of work) share the project's instructions, cloud threads also start with its memory, and Context keeps the files.

**Team handbook, a shared project.** Shared projects can't be upgraded. This one stays on the classic version, and Claude tells her why. New projects, by contrast, are private to their creator and aren't shared with other members.

**Weekly report, which has a scheduled task.** Some projects with scheduled tasks or local folders can't be upgraded, so this one may also stay classic.

A further exception applies to whole organizations: those with custom data retention can't upgrade at launch.

When Priya wants another classic project, she opens the New project dialog in chat or Cowork and turns off Project coordinator, which is on by default while Projects is on for her organization.